**Q: A teammate says message threads aren't possible from Rust at all. True?**

Your teammate is only partly right. The Anthropic Rust SDK does have the `thread` request parameter, so a Rust program can use message threads, the Messages API beta that lets later requests send only new messages. What Rust lacks is the thread helper found in SDKs such as Python and TypeScript.

Without it, your code does the helper's work. Send the `message-threads-2026-08-12` beta header on each request, create the thread first, and continue from the latest response `id` while omitting `system` and `tools`. Keep the whole conversation yourself, and resend it in a new create request when a continue request returns `thread_not_found`.